"Inspect all connections" is the choice in which a TLS-intercepting forward proxy inspects every connection that a Claude Enterprise MCP tunnel makes to Anthropic. The images that need the forward proxy's certificate authority (CA) certificate depend on how the install gets its certificates. With a setup token, add the CA to both images, `tunnel-gateway` and `tunnel-client`. With your own certificates and no setup token, add it to `tunnel-client` only.